**Route first, method last**

Before you fill in OAuth URLs on a connector or edit any metadata document, the authorization server needs a route on the tunnel, applied to the running tunnel stack. Earlier still come two decisions: whether to register an OAuth client of your own, and which method tells Claude the endpoints. The last step is that method alone, never both: either Tunnel OAuth configuration, where a connector setting stores the URLs, or split metadata, where the documents carry separate browser and tunnel hostnames. That is the sequence for OAuth sign-in through an MCP tunnel in Claude Enterprise.